`ZOOM_ROLE` is a required environment variable in the macOS Meeting SDK reference of the Zoom plugin, a Claude plugin in Anthropic's knowledge-work-plugins repository. It sets the signature role, and the reference gives two values:

```
0  attendee
1  host
```

Whereas the SDK key and secret are copied from Zoom Marketplace, the value of `ZOOM_ROLE` is decided by the app's own business logic.